**How to read `expires_at` in a code execution response**

`expires_at` sits next to `id` in the top-level `container` object that a Claude API response includes when Claude runs code with the code execution tool. Despite its name, it is not the container's final deadline. The timestamp is a rolling value that covers a shorter span, and it does not report the 30-day limit. That limit is measured from the container's creation, and after it the container can no longer be reused.